**Q: What keeps the Nakama fleet efficient?**

Mostly its design, according to Shahboz Ibragimov, the business development representative on Anthropic's Japan team who built the Nakama and runs it on Claude Managed Agents (beta). In his October 16, 2026 post he credited three choices. Each agent has one job, so its instructions stay focused on that job. Each working agent runs on a schedule, so it wakes up, does its pass and stops. The agents also share memory, which means that a correction made once is reused everywhere. He named the model that each agent runs on as the other big factor.